**Q: If no legal research tool is connected, the legal-clinic intake summary gets a big warning banner of its own, right?**

No, it should not. The `/legal-clinic:client-intake` skill in Anthropic's claude-for-legal legal-clinic plugin handles the case differently. When no research connector, such as CourtListener, is reachable for the session, the skill tells Claude to record that in the **Sources:** line of the reviewer note and not to emit a standalone banner. For the reviewer note, the skill points to the `## Outputs` section of the plugin's CLAUDE.md. Citations in the summary still carry provenance tags, which show where each cite came from, and the default tag is `[model knowledge — verify]`.